**When the listener-creator skill calls for AI**

The listener-creator skill of the email-agent demo, in Anthropic's claude-agent-sdk-demos repository, names five situations in which an email listener should call AI through `context.callAgent()`:

- detecting urgency, importance or sentiment
- classifying email content or intent
- extracting structured data from email bodies
- making nuanced decisions based on context
- any logic that involves "understanding" the email content

A listener here is a TypeScript file that monitors email events and runs custom logic, and `context` is the `ListenerContext` object passed to its handler.